Reformatting, trimming or refreshing the first turn of a live Claude conversation costs that conversation its preserved thinking, because the API checks that everything ahead of a replayed thinking block is unchanged. A team might still decide to relocate an `AGENTS.md` file or stored memory from the first turn or from `system` into a `tool_result` block. That is an accepted exception, but it remains an edit, and all earlier thinking becomes invalid and must be deleted once as a recorded strip. Outside that case, the opening message stays as last sent.